**Accepting only tokens that were projected for the Claude API**

An operator wants Anthropic to honor the token deliberately projected for Claude API calls and turn away the default-audience token that each Kubernetes pod already holds. Two edits with one shared string accomplish this under Workload Identity Federation. In the pod spec, the projection is given a value such as `https://api.anthropic.com`, so the issued token carries `aud: ["https://api.anthropic.com"]`. On Anthropic's side, the federation rule demands exactly that string. Both settings are named `audience`: one sits under the pod's `serviceAccountToken` projection and the other in the rule's `match` block.